**I'm new to this and have just found the Anthropic Terraform provider on GitHub. Where can I read up properly, and where do I look up one particular resource?**

There are two places. The full documentation for the Anthropic Terraform provider is at platform.claude.com/docs/en/cli-sdks-libraries/sdks/terraform. For a single item, use the Terraform Registry, which has a reference page for every resource and data source in the provider, at https://registry.terraform.io/providers/anthropics/anthropic/latest/docs. That is where you would look up a resource such as `anthropic_workspace`. If you would like to see whole working setups, the `examples` directory of the repository anthropics/terraform-provider-anthropic has complete configurations.